An esports broadcaster buys most of its infrastructure through AWS and wants to run its match-commentary assistant on Claude Platform on AWS. The prototype was built on the Claude API with fast mode, and the team hopes to reuse its throttling code and its operations runbook unchanged.

Part of that carries over. The Claude API's documented rate limits, which cap how many requests an organization can make over a defined period, apply to Claude Platform on AWS, so pacing logic based on them remains relevant. Billing and limit management differ there, so the runbook's steps for those need rewriting. The Claude Console also shows **Custom tier** for every organization on that platform, although the Start, Build and Scale monthly spend caps still apply.

Fast mode is not available on Claude Platform on AWS. The broadcaster has to evaluate the commentary assistant without it before committing to the move.